**Pointing Claude Code at Microsoft Foundry with a complete URL**

A complete endpoint such as `https://my-resource.services.ai.azure.com/anthropic` cannot go in `ANTHROPIC_FOUNDRY_RESOURCE`, because that variable holds a resource name and refuses URLs. Users who prefer to supply the whole address have a separate variable for it. They remove `ANTHROPIC_FOUNDRY_RESOURCE`, since Claude Code allows only one of the two to be set, put the URL in `ANTHROPIC_FOUNDRY_BASE_URL`, and restart Claude Code afterward.